A `ClaudeLanguageModel` value is what you hand to Apple's `LanguageModelSession` when using Claude for Foundation Models, the Swift package in beta, and it serves as the package's entry point. It takes a model `name` and an `auth` credential. Afterwards the session is used as with any Foundation Models provider, and the reply text is in `response.content`. The `.apiKey` credential shown is meant for development.

```swift
import FoundationModels
import ClaudeForFoundationModels

let model = ClaudeLanguageModel(
  name: .sonnet5,
  auth: .apiKey(ProcessInfo.processInfo.environment["ANTHROPIC_API_KEY"] ?? "")
)

let session = LanguageModelSession(model: model)
let response = try await session.respond(to: "Plan a 4-day trip to Buenos Aires.")
print(response.content)
```